# Wrong and Right: Four Mistakes in Claude Code Plugin Commands

The command-development skill in the plugin-dev plugin (anthropics/claude-plugins-official) names four common mistakes to avoid when writing Claude Code plugin commands, and pairs each with a better form. In the code, an exclamation mark before a backticked command runs it in bash, `@` references a file, `$1` is the first argument, and `${CLAUDE_PLUGIN_ROOT}` is the environment variable for the plugin's path.

## 1. Using relative paths instead of ${CLAUDE_PLUGIN_ROOT}

The skill's examples mark the relative script path as wrong.

```markdown
# Wrong
!`node ./scripts/analyze.js`

# Correct
!`node ${CLAUDE_PLUGIN_ROOT}/scripts/analyze.js`
```

## 2. Forgetting to allow required tools

According to the examples, the first form will fail without Bash permission. Declaring the tool in the YAML frontmatter fixes it.

```markdown
# Missing allowed-tools
!`bash script.sh`

# Correct
---
allowed-tools: Bash(*)
---
!`bash ${CLAUDE_PLUGIN_ROOT}/scripts/script.sh`
```

## 3. Not validating inputs

Acting on an unchecked argument is labeled risky. The better version tests the value first and deploys only when it is valid.

```markdown
# Risky - no validation
Deploy to $1 environment

# Better - with validation
Validate: !`echo "$1" | grep -E "^(dev|staging|prod)$" || echo "INVALID"`
Deploy to $1 environment (if valid)
```

## 4. Hardcoding plugin paths

An absolute path into one user's home directory breaks on different installations, the examples say, whereas the variable works everywhere.

```markdown
# Wrong - breaks on different installations
@/home/user/.claude/plugins/my-plugin/config.json

# Correct - works everywhere
@${CLAUDE_PLUGIN_ROOT}/config.json
```

Mistakes 1 and 4 share a remedy, since both the relative path and the absolute path are replaced with one built on `${CLAUDE_PLUGIN_ROOT}`.